A grant-writing assistant on Claude Sonnet 4.6 has begun returning drafts that stop mid-paragraph. The developer sized the output limit to fit a finished draft, and she has bolted on a retry that asks Claude to continue.

The response itself shows the cause: its `stop_reason` is `max_tokens`. Her Claude API requests use adaptive thinking, in which Claude reasons when the request calls for it, at a depth set by `output_config.effort`. The `max_tokens` value must leave room for both the thinking and the answer, so a limit sized for the draft alone can run out.

Two fixes exist: raise `max_tokens`, or lower the effort level. In the Python SDK both are arguments of one call, where `prompt` holds the drafting request:

```python
response = client.messages.create(
    model="claude-sonnet-4-6",
    max_tokens=16000,
    thinking={"type": "adaptive"},
    output_config={"effort": "high"},
    messages=[{"role": "user", "content": prompt}],
)
```